A photo-studio booking tool written in Python already returns good lookups to Claude. Its developer assumes bad ones need a different block type or a separate field for the message, and goes looking for one.

On the Claude API, a failure uses the same `tool_result` block as a success. It has the same `type`, the same `tool_use_id` matching the `id` of Claude's `tool_use` block, and the same `content` field, which now holds the error text. The `is_error` flag is the only difference. In a hand-written loop, where `block` is the tool call and `exc` the caught exception:

```python
# success
{"type": "tool_result", "tool_use_id": block.id, "content": json.dumps(result)}

# failure
{"type": "tool_result", "tool_use_id": block.id, "content": str(exc), "is_error": True}
```

Claude receives both the flag and the text from `str(exc)`.